**My cluster is neither Google's nor Amazon's. Can I skip the `platform` line for the Claude Managed Agents chart?**

Keep it, because the `cma-sandboxes` install fails when it is missing. The setting accepts `gke` for Google Kubernetes Engine, `eks` for Amazon EKS, and `generic` for everything else, which is the value for your cluster. Two more settings of this Managed Agents (beta) Helm chart are required in the same way, `egress.clusterCIDRs` and `egress.cmaServer.public`:

```yaml
platform: generic
egress:
  clusterCIDRs:
    - 203.0.113.10/32     # your cluster's Kubernetes API endpoint
  cmaServer:
    public: true
```

Replace the example address with your own and save the file as `cma-values.yaml`. The chart's install guide explains when `egress.clusterIsPrivate: true` stands in for the `clusterCIDRs` list.